Saved AI conversations form part of the context that agents and people can share on Meko, and six tools on its Claude marketplace listing are named for them. Five follow a create, get, list, update and delete pattern: `conversation_create`, `conversation_get`, `conversation_list`, `conversation_update` and `conversation_delete`. The sixth tool in the Meko plugin's conversation group is `conversation_add_message`.